**Saying hello to Claude from TypeScript**

The simplest thing a developer can send to the Claude API is a greeting. It takes a model name, a cap on response length and a single message with the `user` role. No system prompt appears in this minimal version. With the Anthropic TypeScript SDK installed and a `client` built by `new Anthropic()`, the greeting goes to `claude-sonnet-5` through `messages.create`:

```typescript
const msg = await client.messages.create({
  model: "claude-sonnet-5",
  max_tokens: 2048,
  messages: [{ role: "user", content: "Hello, Claude" }],
});
```

More useful requests, such as a code review, build on this same pattern.